**Q: I learned the hard way that sending a Claude Code session to the background drops whatever I picked with `/project`. Do I still have to work around that?**

That depends on your version. Before v2.1.347, the claude.ai Project you chose for usage reports with `/project` stopped applying when you moved the session to the background. On v2.1.347 or later, a background session keeps that Project, even across restarts.

For an ordinary session, the Project you set applies until Claude Code restarts. One exception holds throughout: a source with higher precedence wins. For example, a valid Project in the `CLAUDE_CODE_ATTRIBUTION_PROJECT` environment variable is sent instead of your `/project` choice. The command itself needs v2.1.345 or later and is available on Enterprise plans, depending on your organization's data and compliance setup.